Every open tab, changed or not, belongs in the report your application sends after a call to the Claude API's browser use tool, because the report is a full inventory rather than a list of differences. If no tabs are open, the list can be empty; otherwise one entry, and only one, is marked `"active": true`. This inventory is the `tabs` field of the `browser_state` content block:

```json
{
  "type": "browser_state",
  "tabs": [
    { "tab_id": "tab-1", "title": "Documentation", "url": "https://example.com/docs", "active": true },
    { "tab_id": "tab-2", "title": "Pricing", "url": "https://example.com/pricing" }
  ]
}
```